Costs for a genealogy research helper on the Claude API have crept up, and its maintainer's habit is to shorten the prompt at random until the number falls. No errors have appeared, so he has not suspected that reuse of the long, shared instructions has stopped.

Prompt caching mostly fails silently, which makes the usage fields in each response the place to watch. Three practices keep it working. Know what a healthy cache loop looks like in those fields, including a nonzero `cache_read_input_tokens`. Re-verify cache health after every change, not just at setup. When reads drop, hunt down the specific invalidator.

Here the maintainer finds the day that reads fell and lists what changed. Candidates include dynamic content entering the cached prefix, a different model (the cache is per-model), or a mid-conversation change of top-level effort on the Messages API.